**Tabletop exercise: a data-migration task that is cut off near the end**

Setup: a Claude Haiku 4.5 executor uses the advisor tool (beta on the Claude API, type `advisor_20260301`), through which it consults a stronger advisor model. Its system prompt is Anthropic's Haiku coding block. The steps below describe what that block asks for in an imagined task.

**Opening moves.** The executor locates the schema files and reads the old migration. The block calls this orientation (finding files, fetching a source, seeing what's there), and it comes first. Writing, editing, and declaring an answer are substantive work, which waits for a consult. Because the task runs longer than a few steps, the block wants at least one consult before the approach is fixed and one before the executor declares done.

**First consult.** The executor writes no summary for the reviewer. `advisor()` takes no parameters, and the task plus every tool call and result is forwarded automatically.

**Disagreement.** The schema shows a nullable column, while the advice treats it as required. The block allows adapting when primary-source evidence contradicts a specific claim, and it forbids silently switching away from retrieved data. The executor makes one more call in the form "I found X, you suggest Y, which constraint breaks the tie?"

**Recurring error.** The same failure keeps returning. Being stuck is a trigger to consult, as is considering a change of approach.

**Interruption.** The executor believes it has finished, and the session ends while the completion consult is running. The block anticipates this: write the file, save the result, or commit the change before that call. The call takes time, and only a durable result survives.